An instructor running a coding workshop wants Claude Code to look things up on the web for students but not to pull in the pages themselves. Until now he has reminded students to type "don't open any links" at the start of each session, and they often forget.

Claude Code has two separate web tools, WebSearch and WebFetch, and an environment variable can remove just one. Setting `CLAUDE_CODE_DISABLE_WEB_FETCH` to `1` turns WebFetch off, and WebSearch remains available. The variable works in Claude Code v2.1.285 or later.

Each student can put it under the `env` key of `~/.claude/settings.json`, where it applies every time `claude` runs, however it was launched:

```json
{
  "env": {
    "CLAUDE_CODE_DISABLE_WEB_FETCH": "1"
  }
}
```

Claude Code then has no WebFetch tool, so the reminder at the start of each session is unnecessary.